Reading back a header value through the API isn't possible once it's saved in the settings for an OpenTelemetry destination on Claude Platform, since such values are write-only. Those request headers, the endpoint URLs, and the destination name are also not encrypted with the customer's key. They stay under Anthropic's key even when an organization uses customer-managed encryption keys (CMEK).